**The API says a token is required, but what if I don't have one?**

I'm still learning the beta Claude Messages API. I have `resumption` enabled and tried to continue a response, and the call failed with HTTP 400 and `resumption_token_required`. What are my options?

**Answer:** While `resumption` is enabled, only a token can continue this response, which is what `resumption_token_required` is telling you. Your next step depends on what the paused response contains.

If the paused response has a token, send that token with the request, in `resumption.token`. If the paused response has no token, there are two ways forward: start a new turn, or disable `resumption`.